`client.beta.sessions.archive(sessionId)` and `client.beta.sessions.delete(sessionId)`, the session cleanup calls in the SDK's beta namespace for Claude Managed Agents, have one trait in common: neither can be reversed. Archiving leaves the session read-only, and there is no unarchive. Deleting is permanent. A finished session that receives neither call stays available as the user's debugging record in the Console session viewer, so both are reserved for cases where the user explicitly asks.